**Q: Why did Qualified Health pick Claude over other models?**

Qualified Health selected Claude after a structured evaluation of multiple models, and it built its platform with Claude Sonnet 4.5. Anthropic's case study names three grounds for the choice: Claude's performance in accurately extracting clinical information, in minimizing hallucinations, and in producing outputs fully traceable to source data. Founder Justin Norden said the company needs models that consistently identify the right clinical signals, avoid introducing errors and make every output fully referenceable to the source data. "In our evaluations for this work, Claude demonstrated the strongest performance across those dimensions," he said. That result comes from Qualified Health's own evaluations for this particular work.